`files-api-2025-04-14` dates from the period when the Claude Files API, the feature for uploading files and referencing them by ID, was in beta. It was the beta header for those requests. The Files API is now out of beta, so Ruby code on Anthropic SDK 1.64.0 or later stops sending the header and calls `client.files` instead, for example `client.files.upload` or `client.files.download`.